A developer adding product descriptions to an online furniture shop expected Claude's reply to be a bare string. He got an object instead, and he also wants to log token counts and notice replies that were cut short.

A Claude Messages API response carries all of that. Here is one from Claude Opus 5.6:

```json
{
  "id": "msg_01XFDUDYJgAACzvnptvVoYEL",
  "type": "message",
  "role": "assistant",
  "content": [
    {
      "type": "text",
      "text": "Hello!"
    }
  ],
  "model": "claude-opus-5-6",
  "stop_reason": "end_turn",
  "stop_sequence": null,
  "usage": {
    "input_tokens": 12,
    "output_tokens": 6
  }
}
```

The words he wants to display are inside `content`, an array of blocks, in a block of type `text`. For logging, `usage` gives `input_tokens` and `output_tokens`. `stop_reason` tells him why the response ended, with values such as `end_turn` or `max_tokens`; the second means the request's token limit was reached. The remaining fields are `id`, `type`, `role`, `model` and `stop_sequence`.